`response.content` holds Claude's reply to a Messages API request, including a request about a document stored with the Files API. It is a list of content blocks, each with a `type`. Code written with the Anthropic Python SDK therefore walks the list and prints the `text` of each block whose type is `"text"`:

```python
for block in response.content:
    if block.type == "text":
        print(block.text)
```

In this snippet, `response` is the return value of `client.messages.create(...)` for a message whose `document` block referenced an uploaded file by `file_id`.